Pulling a retained session transcript from Anthropic on request, with a Compliance Access Key you already hold, is one way to look at Claude Enterprise sessions in Cowork or Claude Code. Receiving per-event telemetry as activity occurs, including token, cost, and host metadata, is another, and it needs a collector you operate. The on-request transcripts come from the Compliance API. The live stream comes from Cowork's OpenTelemetry logging and Claude Code monitoring.